A lookup table in a farm equipment dealer's Slack admin bot maps known error codes to actions and crashes on anything else. It also compares messages word for word, and some never match.

The bot calls the Claude Tag API (beta, Claude Enterprise organizations only), where a response can hold a code in `error.details.error_code`. A code that isn't documented should be handled by its HTTP status, so the table needs a default branch. An unfamiliar code on a `429`, for instance, still means waiting the seconds in `retry-after` before resending.

The failed matches come from how documented messages are written. Braces mark a part that varies:

```text
settings.{setting}: {reason}
```

A real response can read `settings.model: must be a model the organization is offered`. The word "place" in a message, as in "this place runs on a restricted runner pool", means a channel or workspace.